**`reconnect()` in the Zoom plugin's `ZoomWebSocketClient`**

The `reconnect()` method of `ZoomWebSocketClient`, the example class in the Zoom plugin's WebSocket connection reference (anthropics/knowledge-work-plugins), runs automatically after any close whose code is not 1000. It uses exponential backoff, meaning the wait doubles with each attempt, beginning at 1 second and capped at 30 seconds. Because `disconnect()` and `refreshToken()` close the socket with `close(1000)`, those deliberate closes never trigger it.

```javascript
if (code !== 1000) {
  this.reconnect();
}
```

```javascript
reconnect() {
  const delay = Math.min(1000 * Math.pow(2, this.reconnectAttempts), 30000);
  this.reconnectAttempts++;
  console.log(`Reconnecting in ${delay}ms...`);
  setTimeout(() => this.connect(), delay);
}
```